**Where did the "default" permission mode go in Claude Code? I now see something called "Manual". Do I have to rewrite my settings?**

It is the same mode under a new name. Claude Code 2.1.200 (July 3, 2026) renamed the "default" permission mode to "Manual" across the CLI, the `--help` output, VS Code and JetBrains. No rewrite was required, because the value `manual` was accepted alongside `default` instead of replacing it.

On the command line, the new value looks like this:

```bash
claude --permission-mode manual
```

In settings, it is written as `"defaultMode": "manual"`. A few days later, version 2.1.203 (July 7, 2026) added a grey ⏸ badge to the footer when manual permission mode is active.